**Reference: the nine tools of the Flourish MCP Server**

The Flourish MCP Server, offered through the Flourish Financial listing in the Claude marketplace, exposes nine tools. A tool here is a named operation that the server makes available to Claude. Every name begins with the prefix `flourish_`, and the verb that follows sorts the set into four groups.

| Verb | Count | Tools |
|---|---|---|
| get | 4 | `flourish_get_me`, `flourish_get_pending_invitations`, `flourish_get_rates`, `flourish_get_user` |
| search | 3 | `flourish_search_users_by_email`, `flourish_search_users_by_id`, `flourish_search_users_by_name` |
| invite | 1 | `flourish_invite_user` |
| list | 1 | `flourish_list_users` |

Sorting by subject gives a different picture. The three search tools all look for users, and they differ in the identifier named at the end: email, ID or name. Two tools concern invitations even though they fall under different verbs, namely `flourish_invite_user` and `flourish_get_pending_invitations`. That leaves four others: `flourish_get_me`, `flourish_get_rates`, `flourish_get_user` and `flourish_list_users`.

This tool set serves financial advisors. The marketplace listing says the server allows them to explore client data without leaving Claude, and it names access to client details, management of invitations and review of account information as things they can do. The two invitation tools line up by name with the second of those activities.